Switching away from an admin profile in the `ant` CLI leaves something behind: the credential from the `org:admin` sign-in to your Claude Console organization remains stored on disk. When you don't expect to use it in your next admin session, you can have it deleted and its tokens revoked on the server. Logging out by profile name does both, so for a profile called `admin` the command is `ant auth logout --profile admin`.